**I keep seeing the name "Anthropic Economic Index." What does it actually track?**

The Anthropic Economic Index measures how AI is actually being used in the economy. Its data covers that use across occupations, tasks, and places, so it speaks to questions such as which lines of work use AI the most or what kinds of tasks a given profession brings to Claude. Anthropic offers two routes to the index: a connector in claude.ai that lets you ask Claude about the data in plain language, and the full datasets, which are freely available on Anthropic's website.